During testing of a theater's box-office assistant, the agent reassigned a block of seats and nobody was asked first. The developer was puzzled, because the agent toolset had `PermissionPolicy = new BetaManagedAgentsAutoPolicy()` in its `DefaultConfig`, the `auto` policy under which a call can pause for approval.

The seat function was a custom tool, meaning one that the developer's own application implements. In Claude Managed Agents (beta), a custom tool, declared in the Anthropic C# SDK as `BetaManagedAgentsCustomToolParams`, runs without approval unless its own `PermissionPolicy` is set. What happened at the box office was therefore the expected behavior for a custom tool with no policy of its own.

The fix is to set `PermissionPolicy` on the `BetaManagedAgentsCustomToolParams` for seat reassignment itself. Any other custom tool that should not run unapproved, such as one that cancels a booking, needs the same setting individually.